**When Merge into existing skips memory notes**

**Merge into existing**, which folds an imported duplicate project into an existing one in Claude Desktop on third-party (3P), does not always copy the duplicate's memory notes. It skips them in two situations: the app version is earlier than 6.6395.0, or the disk is nearly full. Notes left behind this way are not erased. They remain on the computer, but the app doesn't display them. To get them back, ask your administrator to restore them.